**What does "non-promptable" get us under Anthropic's ZDR rules?**

*Our customers upload invoices and get totals back. They can't steer Claude at all. A colleague says that exempts us automatically.*

There's no automatic exemption. End users are the people outside your company who use your product or service. If they can't direct or prompt the model, your first step is to classify each offering in your product. The next step belongs to your Anthropic account team: if they confirm that you have only non-promptable offerings, you don't need the Platform Zero Data Retention (ZDR) terms for those offerings. Your own classification isn't a substitute for that confirmation. While you're talking to them, ask how the ZDR eligibility check applies to you.